**Q: What goes into a definition for my own tool, and can I skip the description?**

A client tool definition in the Claude API's `tools` array (a client tool is one you run yourself) has three parts. `name` is the tool's name. `description` is optional, so you can skip it, but it is strongly recommended. `input_schema` is a JSON schema for the `input` shape the model will produce in `tool_use` content blocks.

```json
{
  "name": "get_stock_price",
  "description": "Get the current stock price for a given ticker symbol.",
  "input_schema": {
    "type": "object",
    "properties": {"ticker": {"type": "string"}},
    "required": ["ticker"]
  }
}
```

Here the schema describes an object with a required string property, `ticker`. In a Message Batch, the `tools` array goes inside each request's `params`.